**Q: What states can an MCP task be in, and can I show users anything more useful than a spinner?**

A task in MCP Tasks, the Model Context Protocol extension for asynchronous operations, carries status metadata with one of five values:

- `working`
- `input_required`
- `completed`
- `failed`
- `cancelled`

Alongside the status, a task can include status messages, which give the client visibility into how the work is progressing. You can surface them in your interface, for example during a bulk import where partial progress matters. The messages are optional, so a client should not count on every task providing one and may have only the status value to display.